**Reference card: the `to_relative_coordinates` helper for Claude image coordinates (Python)**

This function lives in your application code. It converts a pixel position returned by Claude into fractions in [0, 1] for an image that Claude may have resized server-side.

| Argument | Meaning |
|---|---|
| `x`, `y` | Pixel coordinate from Claude's response |
| `original_width`, `original_height` | Size of the image as uploaded |
| `max_edge` | 1568 by default (standard tier); 2576 for high-resolution-tier models |
| `max_tokens` | 1568 by default (standard tier); 4784 for high-resolution-tier models |

```python
import math

def count_image_tokens(width, height):
    return math.ceil(width / 28) * math.ceil(height / 28)

def resized_size(width, height, max_edge=1568, max_tokens=1568):
    def fits(w, h):
        return (math.ceil(w / 28) * 28 <= max_edge
                and math.ceil(h / 28) * 28 <= max_edge
                and count_image_tokens(w, h) <= max_tokens)
    if fits(width, height):
        return (width, height)
    if height > width:
        resized_h, resized_w = resized_size(height, width, max_edge, max_tokens)
        return (resized_w, resized_h)
    aspect_ratio = width / height
    lo, hi = 1, width
    while lo + 1 < hi:
        mid = (lo + hi) // 2
        if fits(mid, max(round(mid / aspect_ratio), 1)):
            lo = mid
        else:
            hi = mid
    return (lo, max(round(lo / aspect_ratio), 1))

def to_relative_coordinates(x, y, original_width, original_height,
                            max_edge=1568, max_tokens=1568):
    resized_w, resized_h = resized_size(
        original_width, original_height, max_edge, max_tokens
    )
    return (x / resized_w, y / resized_h)
```

**Dependency.** `resized_size` is the same calculation used for resizing an image before upload. Here it reconstructs the dimensions Claude worked on, so callers supply only the upload's size and the limits of the model they called.

**Sanity check.** With the defaults, `rel_x, rel_y = to_relative_coordinates(462, 653.5, 1075, 1520)` handles a table corner on an A4 page. The page resizes to 924x1307, both fractions are 0.5, and `print((rel_x * 1075, rel_y * 1520))` shows `(537.5, 760.0)`.

**Warnings.** Limits from the wrong tier produce plausible fractions that are all displaced, with no exception to alert you. The function has no clamp, so bound `x` and `y` to the resized dimensions before rescaling. It cannot be used for PDF uploads, since it needs an uploaded image's pixel dimensions.